Three values of a webhook endpoint can be encrypted with your own key, and the address is not one of them. Anthropic applies a customer-managed encryption key to the signing secret, the `name`, and the `description`, and doesn't apply it to fields such as `url`. Whether this happens depends on one workspace. Endpoints for Claude API organization webhooks (beta, `/v1/organizations/webhooks`) live in the organization's default workspace, so the encryption applies only if that workspace uses such a key.